A vineyard's agent writes tasting notes, and one bottle's description mentions the wrong grape. The developer wants to find each place where "Grenache" came up during the run and send only those parts to a teammate.

The transcript in the Console session viewer for Claude Managed Agents handles both steps. The viewer is open to Developers and Admins under **Managed Agents** > **Sessions**. Its transcript is grouped by model request, showing thinking, tool calls with their inputs and results, and streaming text.

She types the word into the **Filter events** box, which matches on ID, type, tool name or text, and presses Enter to step between matches. Then she copies the transcript or downloads it as JSON. While a filter is active, the export is filtered too, so she must clear the box first if she wants the complete run.